**I generate Python client code for Claude Managed Agents from whatever task a user types in. When they give no grading criteria, should the code stop and ask?**

Draft the criteria from their task description. For a job with one deliverable, write 5-10 concrete criteria covering the artifact's format, required content and quality floor, and comment them as a starter rubric to tune. A missing rubric is never a reason to drop the outcome, the graded work loop in Managed Agents (beta).

```python
# Starter rubric: tune before relying on it
RUBRIC_MD = """
- Output is a single .csv file
- First row is a header row
- CSV has a `name` column with no empty cells
- CSV has a numeric `price` column
- No duplicate rows
"""

client.beta.sessions.events.send(
    session_id=session.id,
    events=[
        {
            "type": "user.define_outcome",
            "description": "Build a product price list in .csv",
            "rubric": {"type": "text", "content": RUBRIC_MD},
        }
    ],
)
```